**Requiring a verified device for remote sessions without changing chat or API use**

An administrator may want to limit which devices can watch or direct a local Claude Code session remotely, while ordinary Claude chat, terminal use of Claude Code, and API calls carry on as before. One setting has that reach: it checks the device when someone opens Remote Control sessions through claude.ai, the Claude mobile apps, or Claude Desktop, and it also applies to Computer access in Cowork. That setting is Trusted Devices.